Admins who need to pull their organization's token usage and its cost in US dollars got four new endpoints for that purpose, announced by Anthropic on May 7, 2026. The release was a public beta, and it was aimed at Claude Enterprise organizations on consumption plans. The interface that carries these four endpoints is the Claude Enterprise Analytics API.